**Worked example: `/pre-meeting` with a custodian and no portfolio platform**

Suppose an advisor runs `/pre-meeting`, from Anthropic's Claude for Financial Advisors plugin, for a hypothetical two-person household. A CRM and a custodian are connected, the custodian supplies the shared figures, and no portfolio platform is connected.

**Totals.** Client Snapshot shows the custodian's accounts under the Total AUM label, with a note beside the figure that it covers the custodian's accounts only, so a partial total never reads as the household's. Open account alerts go under Since We Last Met. Portfolio Review receives scheduled transfers, holdings, cash, gains and large flows, while performance vs. benchmark and drift read "— pending [portfolio platform]".

**Milestones.** The skill checks key dates against 50 (catch-up contributions), 59½ (penalty-free withdrawals), 62-70 (Social Security), 65 (Medicare) and the RMD (required minimum distribution) age. If one member is 64, that person is inside the Social Security range and approaching Medicare, so both are listed in Planning Opportunities.

**RMD age.** Assume the CRM records no RMD age and the members were born in 1958 and 1961. The birth-year rule gives 73 for the first (1951-1959) and 75 for the second (1960 or later). A member born before 1951 would already have reached it, and an age given by the CRM would take precedence over the rule.

**Other planning items.** Positions with unrealized losses at the custodian become tax-loss harvesting candidates, joining proactive items such as rebalancing, Roth conversion, RMD/QCD planning, 529 funding, beneficiary review and insurance gaps. The custodian's distribution activity appears too, but it reports no RMD status, which must come from the CRM or the advisor.